`429 Too Many Requests` is the error Claude in Microsoft Foundry returns when you have exceeded your rate limit. The application-side response is retry logic with exponential backoff, where the wait grows between successive attempts. You can also consider asking for a rate limit increase, which is requested through the Azure portal or Azure support.